App status for Linked billing (Claude Platform OAuth, beta) appears on the Claude Console's OAuth apps page and takes one of four values:

- **Testing**: you haven't published the app.
- **In review**: Anthropic is reviewing the app or a change to it.
- **Not approved**: Anthropic reviewed the app or the change and didn't approve it.
- **Active**: the app is live, and any eligible customer can link to it.